A developer-tools lead added an internal plugin marketplace to her company's third-party (3P) Claude Desktop configuration and marked it to install automatically. On an older build it simply vanished from the marketplace list. After an update it appears, with a warning attached.

Both outcomes trace to an unpinned entry in `allowedPluginMarketplaces`. For 3P deployments, Claude Desktop v1.46388.1, released 2026-09-04, changed the handling of entries set to `auto_install` or `required` that lack a pinned commit SHA, or that lack `manifestSha256` for a `url` source. Such entries began showing as available with a configuration warning, instead of being removed from the marketplace list.

The warning points to the missing pin. She should check whether her entry has a pinned commit SHA or, if it uses a `url` source, a `manifestSha256` value.